Despite its name, `github_repository` is the resource type for every Git host in self-hosted Claude Managed Agents, GitHub or otherwise. Include it when you create a session, supplying the repository's HTTPS URL and an access token. Review the list of people with commit rights first. Anyone able to commit can place instructions for the agent in skills under the repository's `.claude/skills` directory.